**Q: I've practiced for years and assume I still need to check the citations in these AI regulatory digests myself. Does the plugin agree?**

It does. The digest from the reg-feed-watcher skill in Anthropic's claude-for-legal regulatory-legal plugin closes with a footer warning that its regulatory citations are AI-generated and have not been checked against a primary source, and that such citations are sometimes fabricated, misquoted or stale. Before acting on any rule, guidance or enforcement action, you are told to confirm accuracy, effective date and current status against Westlaw, your firm's research platform or the issuing authority's website. Source tags show where each citation came from. Items with `verify` tags, such as `[web search — verify]`, carry higher fabrication risk and should be checked first.